**Q: I have a file ID from Zoom Docs. Which calls let me read its metadata, change it, and see what's nested beneath it?**

Three File Management operations in the Zoom Docs API cover this, per the Zoom plugin's endpoint reference in Anthropic's knowledge-work-plugins repository. Reading and changing metadata share one path and differ only by method: GET fetches the file's metadata under the operation ID `QueryFileMetadata`, and PATCH modifies it under `ModifyMetadata`. To list all children of the file, add `/children` to that path and send a GET, which is the `ListAllChildren` operation.

```
GET   /docs/files/{fileId}            QueryFileMetadata
PATCH /docs/files/{fileId}            ModifyMetadata
GET   /docs/files/{fileId}/children   ListAllChildren
```